**I assumed "Give Claude the right context" on Claude Academy only covered uploading files. Do I need a different course for tracing answers back to my documents?**

You don't, because that course goes beyond uploading. Its second module, "Answers that point to their sources", has two lessons on working with your own documents. The first, "Show where Claude's answers about your documents come from", teaches how to tie an answer to the material behind it, which is the tracing you're asking about. The other, "Send Claude only the documents that match a user's question", teaches how to narrow what goes into a request to the documents relevant to what the user asked. Sending and reusing files is the subject of the preceding module, "Put a file in a request".